**Skill files and company context**

Skill files in a plugin from Anthropic's knowledge-work-plugins repository encode domain expertise, best practices and step-by-step workflows, and Claude draws on them automatically when they are relevant. They live in the plugin's `skills/` folder. The repository's README also makes them the place for company context: you drop your terminology, org structure and processes into the skill files "so Claude understands your world." The README labels this customization "Add company context."